**`stop_reason: "refusal"` and the SDK thread helper**

A response with `stop_reason: "refusal"` reaches your code as usual when you use the SDK thread helper for Claude API message threads (beta). The helper doesn't keep the refused turn, though. It takes back the messages that you passed to that call, and its next turn is a create request that opens a new thread with the conversation as it stood before the refusal. Streams follow the same rule: if you quit reading after the stream has shown `stop_reason: "refusal"`, the helper counts the turn as refused.